`tool_reference` blocks have exactly one valid place among Claude Messages API tool results: alone in the `content` of a call's single final result. Inside a running result or a late result, they cause the 400 error ``a `tool_result` that holds a `tool_reference` block``, even when no other block is present. Inside a final result next to text, an image, or a document, they cause a different 400 error, `cannot be mixed with other content`.